# How to Have an Agent Verify the Verifiable React App

These steps apply to Verifiable React, the Vite + React todo app in `how-we-claude-code/phase-3-verify` of Anthropic's anthropics/cwc-workshops repository, an unmaintained workshop sample. In this app a unit is a registered component or feature, and a fixture is a named, reproducible render configuration for it.

**1. Install and start the app.**

```sh
bun install
bun run dev
```

The app is served at http://localhost:5199 and the verification dashboard at http://localhost:5199/verify.

**2. Have the agent list what can be verified.** Tell an AI agent, or Playwright, to open `/verify` and run `window.__verify.manifest()`. The object `window.__verify` is a structured, versioned API for machine consumers, and its manifest covers every unit × fixture × verifier.

**3. Send it to one unit.** Every unit × fixture pair has a deep-linkable route, `/verify/:unit/:fixture`, which mounts only that unit in a known state without the app shell. Append `?chrome=0` when a clean screenshot is wanted.

**4. Confirm the verdict.** The call `__verify.current()` returns the structured result for whatever is mounted:

```js
window.__verify.current().verdict === 'PASS'
```

To run the full matrix and get its results, use `await __verify.runAll()`.

**5. Break something.** Remove `data-verify-total`, one of the state attributes that components emit into the DOM, from `TodoApp.tsx`. According to the README, the `dom-contract` and `counts-add-up` checks then fail with a precise diagnosis in three places: the dashboard, `window.__verify`, and the output of the headless run.

```sh
bun run verify
bun run typecheck
```

The first command runs the full verification matrix headlessly with vitest and jsdom, and the second checks types. The dashboard is a human rendering of the data that `window.__verify` exposes, so you and the agent see the same truth.